**Tracing a "different conversation" message to its cause**

A support bot on Claude Fable 5.2 starts logging 400 errors that describe a thinking block with the words `is bound to a different conversation`, although every turn belongs to one chat. The wording points to content, not to a mix-up between chats. Either the system prompt, tools, or an earlier message changed after Claude produced that block, or a thinking block between others was left out or moved. The test that failed is the prefix check, listed in the Claude API reference as the conversation check.